**Q: Half my GoHighLevel pipeline ghosted me months ago. Could Claude help me try those people again without blasting messages I haven't seen?**

The `revive-quiet-leads` skill in MakeBox's Lead Follow-Up for GoHighLevel plugin is built for that. It finds GoHighLevel leads who stopped answering, the ones people tend to call cold, dead, old or ghosted. For each of those leads it writes one short message intended to bring the person back. On your worry about unseen messages, the skill's description states that the message is sent only after approval, so it does not go to the lead until you have accepted it.